**Q: What happens in ai-governance-legal policy-monitor if my use case isn't in the registry?**

The skill drafts a row for it. In direct query mode, where you describe a proposed AI practice to the policy-monitor skill of Anthropic's AI Governance plugin, the output has a "Use case registry" section. If the use case is missing from the registry, that section says to add an entry to the Use case registry in `~/.claude/plugins/config/claude-for-legal/ai-governance-legal/CLAUDE.md` and supplies the row, giving the use case, Approved or Conditional, and the conditions:

```
| [use case] | [Approved/Conditional] | [conditions] | — |
```

The row is only a draft. The skill does not update the registry automatically, and a human reviews the entry before it is added.